**Q: We grouped the Claude Enterprise usage report by Slack channel, and some of our 300 channels are missing on certain days. Shouldn't there be an "other" row for the rest?**

There is no such row. When you use `group_by[]` on the legacy `GET /v1/organizations/analytics/usage_report` endpoint, each time bucket reports at most its top 100 groups. A group beyond that cap has no row in that bucket, and no remainder row collects what was left out.

Grouped buckets are therefore not exhaustive when a dimension, such as `slack_channel_id` in your case, has more than 100 distinct values. The cap applies per bucket, which is why a channel can appear on one day and not on another. Don't treat the sum of the grouped rows as your total. Omit `group_by[]` to get one total per bucket.